**Decision guide: where to begin with Email List Growth - Automations.app**

Email List Growth - Automations.app is a Claude marketplace plugin for growing an email list. The situations below each point to a starting place, based on how the plugin's listing describes its skills.

*If signups are low, or a growth plan is needed:* begin with `email-list-growth-audit`. It examines a website URL or a signup funnel, then sets priorities for list growth among popups, forms, landing pages, social and offline channels.

*If people already find the content through search, a blog or YouTube:* `content-upgrades-and-newsletter-growth` fits. Its sources of subscribers are search traffic, blog posts, YouTube descriptions, resource hubs and evergreen content. Its methods are signup placements and relevant content upgrades, meaning extra material related to what the visitor came for.

*If a resource, video or bonus page could be exchanged for an email address:* choose `content-gate-popups`. This skill handles the planning and setup of email capture content gate popups and content lockers, which hold material back until an address is submitted. Part of its job is drawing the line between what remains public and what unlocks after submission.

*If the audience is mostly on social platforms or at in-person events:* the plugin still applies. Its listing says newsletter subscribers can be captured through social DMs, comment keywords, QR codes and offline events, along with quizzes, referrals and blog traffic.